Hana teaches high school chemistry and has never written a line of code. She wants a quiz app for her students, and she knows her first description will miss things. Her worry is being stuck with version one, unable to see progress or understand what was made.

The Replit plugin in the Claude marketplace addresses each part of that worry. Its listing says users of Replit's MCP server can iterate on their apps conversationally, so Hana can request changes by continuing to talk. Users can also ask Replit Agent, which powers the server, questions about their project. That gives her a way to find out about her quiz app by asking. A live preview URL is available as the app builds, so she has a link for looking at it along the way. On her lack of programming background, the listing states: "No coding experience required."